**Q: Is "Agents that remember" the Code with Claude session that Boris Cherny gives? I thought it was a short talk about context windows.**

No, "Agents that remember" is a hands-on workshop at Code with Claude, and Sam Jiang of Anthropic leads it. Boris Cherny, also of Anthropic, is listed for a different slot, the Community general session on the Founder stage from 09:30 to 09:45. Sam Jiang's workshop lasts 45 minutes and is scheduled from 12:00 to 12:45. Its subject is what an agent forgets between sessions. The workshop's description states the problem this way: "Every time you close a session, your agent loses everything it learned."